To begin authorizing a browserless device with Zoom, an app needs a code for itself, a code for the user, an address to send the user to, and timing limits. All of these arrive in one response, which allows 15 minutes and sets a 5-second polling interval:

```json
{
  "device_code": "DEVICE_CODE",
  "user_code": "abcd1234",
  "verification_uri": "https://zoom.us/oauth_device",
  "verification_uri_complete": "https://zoom.us/oauth/device/complete/{CODE}",
  "expires_in": 900,
  "interval": 5
}
```

Per the Zoom plugin's zoom-oauth skill (anthropics/knowledge-work-plugins), the app gets it from `POST https://zoom.us/oauth/devicecode?client_id={CLIENT_ID}` with the header `Authorization: Basic {Base64(ClientID:ClientSecret)}`, the first step of the device flow.